Before a design review, a UX researcher at a travel company needs a few real examples of people using the new date picker. Kenji knows the recordings exist in his team's OpenReplay data, but he wants to phrase his request the way he would put it to a colleague.

With the OpenReplay plugin added to Claude, he can. The plugin's Marketplace listing states: "Query your OpenReplay data using natural language." It also names two session tasks, searching user sessions and replaying them. A replay plays back a recorded session, which is the evidence Kenji wants to bring to the review.

He finds the plugin at claude.com/marketplace/plugins/openreplay and adds it to Claude. After that, he writes his question in normal sentences, searches the sessions, and replays those that bear on the date picker.